Priya spent an afternoon with Claude Code in VS Code working out the steps for a database migration, and Claude wrote them up as a plan. When she continues in a new session, a notice appears: `Plan not copied: The new session starts without a plan file.` She starts hunting through folders, thinking she has to move a file by hand.

The message means what it says: the new Claude Code session has no plan file. The recovery step in VS Code is a request to Claude. If Priya needs the plan, she asks Claude to write it again in the new session, for example: "Write the plan for the database migration again."

The step is conditional. If she no longer needs the plan, the message asks nothing of her.